**Q: My React Native Zoom embed is broken. I heard the Claude plugin's skill for it has a quick checklist as well as troubleshooting docs. True?**

True. The `zoom-meeting-sdk-react-native` skill in the partner-built Zoom plugin (anthropics/knowledge-work-plugins) includes `RUNBOOK.md`, listed under Operations and described as a "5-minute preflight and debugging checklist."

Three troubleshooting documents sit alongside it. `troubleshooting/common-issues.md` covers common issues, `troubleshooting/version-drift.md` covers version drift, and `troubleshooting/deprecated-and-contradictions.md` covers deprecated items and contradictions. If the trouble seems to involve the native bridge, the layer between the `@zoom/meetingsdk-react-native` JS wrapper and the iOS/Android SDKs, the skill's `references/native-bridge-notes.md` describes behavior differences and gotchas.